**To save money I'm planning to drop `"display": "summarized"` in production. How much will that cut?**

Nothing. A Messages API request costs the same with the summary or without it. These two settings are priced alike:

```python
thinking={"type": "adaptive"}
thinking={"type": "adaptive", "display": "summarized"}
```

Thinking is the reasoning Claude does before it answers, and every bit of it is billed as output tokens, visible or hidden. The `display` key decides whether each thinking block contains a readable summary; it doesn't make the reasoning cheaper. If routine requests are costing too much, lower effort instead, since effort governs how readily and how deeply Claude thinks. Keep the summary wherever it helps you debug a prompt or explain an answer to users.